Permissions that an advisor or operations staff member already has in Orion and in Redtail continue to be respected when that person works with the data through Claude. That is Orion's own statement, made in its Claude marketplace listing. It applies to the Orion plugin, which links Claude with the Orion Connect portfolio accounting solution and the Redtail CRM.